**Four questions for picking a Zoom bot type**

Whose meetings are being processed is one deciding question in the Zoom plugin's Meeting SDK Bot (Linux) guide, alongside interaction, visibility and practical needs. External meetings, observation or transcription only, invisible operation and minimal resource usage each point to an RTMS bot, a read-only service. Your own meetings, chat and reactions, a spot in the participant list and local recording control each point to a Meeting SDK bot.